**Q: I edited tau2-bench's `pyproject.toml` to get uv to resolve. My understanding is that I should throw away the old lockfile first and keep these changes out of git. Correct?**

That's correct on both counts. According to the τ-bench setup guide of Anthropic's "Picking the Right Model" workshop, once you have edited `pyproject.toml` you should delete the stale `uv.lock` before re-running `uv sync`. The rule covers the edits that the guide suggests, such as narrowing `requires-python` to `">=3.12,<3.13"` or removing the `voice` extra.

On committing, the guide says not to, because the edits are "local workarounds, not upstream fixes." They exist to get your own clone of `sierra-research/tau2-bench` installed.